The morning brief is one of the Claude use cases in Anthropic's guide "The AI Investment Firm." A scheduled task runs overnight and gathers the market updates that affect the book: news, broker commentary, pre-market moves, portfolio-company updates and model changes. It ranks these items by position size and move. Before the day starts, a one-page brief goes to whichever channel the team prefers, such as email, Slack or a dashboard.